A support engineer is building a small status page for her team. It should show the active Grafana alarms with a given name, how alarms are bundled for notification, and which version of the alert-handling component is running. Grafana's Alertmanager-compatible endpoints answer all three, as listed in the grafana-api skill's reference (grafana plugin, `anthropics/claude-tag-plugins`). They live under `/api/alertmanager/{am}/api/v2/`, where `{am}` is `grafana` for the built-in Alertmanager or the datasource UID of an external one.

```
GET /api/alertmanager/grafana/api/v2/alerts
GET /api/alertmanager/grafana/api/v2/alerts/groups
GET /api/alertmanager/grafana/api/v2/status
```

The `alerts` path lists active alerts and accepts `filter` with a matcher such as `alertname="X"`, plus `silenced`, `inhibited` and `active`. The `alerts/groups` path returns alerts grouped per notification policy, and `status` returns the Alertmanager config and version.